**Named arguments and routing in PHP calls to Claude on Bedrock**

Whether a PHP request to Claude on Amazon Bedrock's `bedrock-runtime` endpoint is routed globally or through US regions depends on the first segment of one string, `global.` or `us.` in the `model` argument. The other named arguments are camel-cased `maxTokens` and a `messages` array. Claude Opus 4.6 can return a 400 error on API version `2026-10-21`, the latest SDK's default, so the SDK version should stay pinned. After `use Anthropic\Bedrock;`, the factory that builds the client is `Bedrock\Client::fromEnvironment()`.

```php
<?php

use Anthropic\Bedrock;

$client = Bedrock\Client::fromEnvironment();

$message = $client->messages->create(
    maxTokens: 256,
    messages: [
        ['role' => 'user', 'content' => 'Hello, world']
    ],
    model: 'us.anthropic.claude-opus-4-6-v1', // US regional
);
```